**Q: What does a bad synthesized answer look like, according to Anthropic's enterprise-search plugin?**

The plugin's knowledge-synthesis skill, in the knowledge-work-plugins repository, gives Claude a "Do not" list of anti-patterns, and several entries concern what an answer includes or leaves out. Claude should not include irrelevant results just because they matched a keyword. It should not bury the answer under an explanation of methodology; the skill says to lead with the answer instead. Omitting source attribution is another listed failure, since all claims are to be attributed. Cutting too much is on the list as well, in the words "Summarize so aggressively that useful detail is lost".